**Q: So nothing ever gets removed from MCP once it's in the protocol?**

Removal can happen, and there is a defined route for it. When a feature is taken out of the Model Context Protocol (MCP), the removal follows MCP's Feature Lifecycle and Deprecation process.

Your impression has a basis, though. The MCP design principle "stability over velocity" describes removal as nearly impossible for a protocol this widely adopted, and it treats each addition as a permanent commitment. "Nearly impossible" stops short of "never," but a proposal author shouldn't count on later removal as an easy exit if a feature turns out poorly.